**Q: Once a Claude Managed Agents session is finished, does its transcript disappear automatically? I figured ZDR would take care of that.**

It stays. Sessions in Claude Managed Agents (beta on the Claude API and Claude Platform on AWS) are stateful resources, and a session's transcript persists until you delete it. If you want a transcript gone, deleting it is a step that you take yourself.

ZDR (zero data retention) generally doesn't apply here, because Managed Agents is not eligible for it. The single exception is self-hosted Managed Agents under Legacy ZDR. Both halves of that exception matter: the deployment has to be self-hosted, and it has to fall under Legacy ZDR.